**Q: I'm reusing one `case_type` enum for the Claude directory "created" and "replied" activities. The values are identical, right?**

They differ by one value. The Compliance API's `claude_directory_case_replied` activity, recorded when a member of the organization replies to one of the organization's open cases in the Claude directory, lists four `case_type` values: `appeal`, `unspecified`, `upload_hosts_request` and `verified_request`. The `claude_directory_case_created` activity, recorded when a case is opened, lists those four plus `oauth_app_review`. Both activities come from `GET /v1/compliance/activities` and carry `case_id`, in a form such as "dcas_01HX...". On a reply, `case_id` names the case that was replied to, and `case_type` says what that case asks for.